**Q: I'm new to this. My PDF has tables in it, and I want the rows out rather than one blob of text. What does the research-agent demo's `pdf` skill use?**

The `pdf` skill in Anthropic's claude-agent-sdk-demos repository uses the Python library pdfplumber for text and table extraction. You open the file with `pdfplumber.open` in a `with` block and work page by page. `page.extract_tables()` returns the tables on a page, and each table can be iterated row by row:

```python
import pdfplumber

with pdfplumber.open("document.pdf") as pdf:
    for i, page in enumerate(pdf.pages):
        tables = page.extract_tables()
        for j, table in enumerate(tables):
            print(f"Table {j+1} on page {i+1}:")
            for row in table:
                print(row)
```

Inside the same kind of block, `page.extract_text()` extracts a page's text with layout.